**How do I kill what's running inside a sandbox pod that Kubernetes is already terminating? And which container do I target?**

For self-hosted Claude Managed Agents, target the `worker` container and run this, with the pod's name in place of the example:

```bash
kubectl -n cma exec cma-sandbox-x7k2p -c worker -- \
  /bin/sh -c 'kill -KILL -1'
```

A session can have more than one `Terminating` pod, so run the command in each pod of your session. Work out which session a pod belongs to before you run it, because in another session's pod the same command ends that session's work. `/workspace` can go with the pod, so decide first whether to copy the session's files.